Cleaning up the namespace of a Claude Enterprise MCP tunnel starts with a look at `values.yaml`. If it names `tunnel-ca` or `tunnel-tls`, that Secret stays. Next, consider the certificate option. Under "Setup token" or "Your own CA", renewal of the server certificate relies on a certificate authority (CA) key, and that key sits in the Secret named `mcp-tunnel`, so leave it alone. Whichever option you chose, don't remove `tunnel-connect`.